**The interactive question tool and other additions in Claude Code 2.0.21**

The interactive question tool was added to Claude Code in version 2.0.21, dated October 18, 2025. Alongside it, the release made Claude ask the user questions more often in plan mode. Two further changes shipped in 2.0.21: Claude Code began supporting the MCP `structuredContent` field in tool responses, and Haiku 4.5 became a model option for users on the Pro plan.